Prompt caching on the Claude API spares the model from re-reading the prefix, the cached opening part of a prompt. It does not reduce what the client sends. Every call still uploads the whole conversation, and the API handles all of it again before the model starts. Message threads are the feature aimed at that repeated upload.